**Q: I've just added Anthropic's Product Management plugin. What can I actually type to get it going?**

The Product Management plugin, from Anthropic's knowledge-work-plugins repository, provides seven slash commands, each typed with a leading `/`:

- `/write-spec` writes a feature spec or product requirements document from a problem statement.
- `/roadmap-update` updates, creates, or reprioritizes a roadmap.
- `/stakeholder-update` generates a weekly, monthly, or launch update.
- `/synthesize-research` synthesizes user research from interviews, surveys, and tickets.
- `/competitive-brief` creates a competitive analysis brief.
- `/metrics-review` reviews and analyzes product metrics.
- `/brainstorm` works through a product idea, problem space, or strategic question with a thinking partner.